Two colleagues at a customs-paperwork assistant disagree about connecting a shipping client's bucket: one wants to click through a screen, the other wants a script. Claude Platform supports both for Enterprise Frontier Safeguards (EFS).

The Claude Console route begins on the Data retention page (https://platform.claude.com/data-controls/retention). With **Organization** selected at the top, follow **Connect storage** under **Storage destinations**. The Admin API route is a call to `POST /v1/organizations/external_storage`.

One condition settles the argument. The Console dialog box should show the checkbox **Use this storage destination exclusively for one of your customers**. If it doesn't appear, cancel the dialog and register the bucket with the Admin API, setting `user_profile_id` to the client's user profile ID. Carrying on without a profile is risky: it can't be added later, and other customers' data can end up in the bucket.